**Which companies has Anthropic named as using Claude Opus for security work?**

Wiz, Palo Alto Networks, and Accenture are three. Anthropic named them in its May 21, 2026 article, "How our partners are putting Opus to work for cybersecurity," which described these companies as using Claude Opus to find and fix vulnerabilities faster and to deploy AI defense at scale. The article's summary introduced them with the words "companies like Wiz, Palo Alto Networks, and Accenture," so Anthropic offered the three as examples of its cybersecurity partners rather than as a complete list.